# Reading an agent session: four Claude Fable 5.2 habits in one log

A developer asked a coding agent running on Claude Fable 5.2 at `medium` effort to add a retry option to an upload module and update its callers. The harness prompt encouraged delegation and said nothing about whose code this was. The log below is illustrative.

```text
[1] tool call, no message to the user first
[2] many more tool calls, one short sentence of text
[3] three subagents started to search for callers
[4] new option added inside the existing class
[5] "I noticed a bug in a nearby function and left it unchanged."
[6] "Two callers remain. Shall I continue?"  (turn ends)
```

**Lines 1 and 2.** Claude Fable 5.2 might make its first tool call without announcing its plan, and long runs of tool calls can go by with little user-facing text.

**Line 3.** The amount of delegation depends on the harness and the tasks. In an agentic coding product whose prompts invite delegation, Claude Fable 5.2 delegates readily, and subagents can account for a large share of the session's cost.

**Lines 4 and 5.** In Anthropic's testing on small coding tasks, a prompt silent about code ownership led Claude Fable 5.2 to tend toward adding to the existing structure and reporting nearby problems instead of fixing them. The prompt should say who owns the code.

**Line 6.** On long, multistep tasks, Claude Fable 5.2 sometimes ends its turn with work unfinished. The ending can be a list of what remains, an offer to continue, or a stop at an ordinary obstacle. It happens more often at `low` and `medium` effort.